**Building a settings dropdown for our Claude Sonnet 5 integration. What effort options exist, and which should be preselected?**

There are five: `low`, `medium`, `high`, `xhigh` and `max`. Preselect `high` if you want the dropdown to mirror the Claude API's own behavior, because Claude Sonnet 5 falls back to `high` when effort isn't specified. Claude Sonnet 4.6 had the same default.

For the help text, describe effort as a dial between intelligence and token spend. Turning it down gives up some capability and gets faster speed and lower cost in return. It is worth experimenting with several levels on your own tasks, since that is how you tune token usage against intelligence for a given workload.